**The `allow_remote_sessions` organization policy in Claude Code**

`allow_remote_sessions` is the organization policy that governs whether Claude Code cloud sessions are available. With it switched off, neither cloud sessions nor the commands that rely on them can be used, and Claude Code reports:

```text
Cloud sessions are disabled by your organization's policy. Contact your organization admin to enable them.
```

You can keep working in a local session. A variant that names a credential and ends with `Cloud sessions use your claude.ai login.` is a separate case.